**Helm or Docker Compose: what changes for MCP tunnel security in Claude Enterprise**

An organization can deploy the tunnel client and proxy of a Claude Enterprise MCP tunnel with Helm on Kubernetes or with Docker Compose on a Linux host. The choice affects two of the details below and leaves the others alone.

**What differs**

The first difference is how an install is identified when its certificate authority (CA) fingerprint is printed. On Helm, each install is addressed by its own name and cluster context. On Docker Compose, its own deployment directory serves that purpose.

The second is the data reported when the tunnel client connects. Only a Helm deployment sends Anthropic the chart version.

**What stays the same**

- Either way, the client sends the tunnel ID, the versions of the tunnel client and the proxy, and the route names the organization picked, for example `docs`.
- The list of CAs in use has to cover every install. Stopped installs are included, as are installs that share a cluster or a host.
- Anthropic sends no email when a CA changes, so watching for a CA that the organization didn't add falls to the organization. The addition is visible on the tunnel's page in Organization settings > Tunnels, and in the Compliance API when that is turned on. Both records arrive through Anthropic's content delivery network (CDN).
- All content and traffic transiting the tunnel is the organization's responsibility. Each MCP server must require OAuth and be limited to the tools its purpose requires.